A podcast network wakes a worker whenever its show-notes agent begins a run. The developer wants the job loop to clear whatever is waiting and then end, and has been planning a hand-written counter of empty responses to decide when to quit.

The work poller in Claude Managed Agents covers this with two settings. For a self-hosted sandbox, where your worker runs the agent's tools and claims jobs from Anthropic's work queue, set `drain=True` so the poller stops when the queue is empty, and `block_ms=None` so polling is non-blocking. In the Python SDK:

```python
client.beta.environments.work.poller(
    environment_id=environment_id,
    environment_key=environment_key,
    block_ms=None,
    reclaim_older_than_ms=2000,
    drain=True,
    auto_stop=False,
)
```

Iterate over it with `async for` in a background task started by the `session.status_run_started` webhook. When given a number, `block_ms` accepts 1 to 999.